Picking the middle option feels safe, so a developer of a wine-region guide app sets Claude Fable 5.2 to `medium` effort for its web research without testing. Effort is the per-request level on Claude Platform that exchanges cost for intelligence.

Anthropic's DeepResearch Bench II figures from November 2026, taken before Claude Fable 5.2's release, give little support for that choice. Over 44 fully graded tasks it scored 54.5% at `low` ($1.50 USD per task), 55.0% at `medium` ($2.20 USD), and 57.7% at `high` ($4.86 USD). The task-by-task gain of `medium` over `low` was 0.6 points, with a 95% interval of -0.6 to 1.8 that includes zero. `high` beat `low` by 3.3 points (1.7 to 4.9) at about 3.2 times the cost.

The comparison to run on the app's guides is `low` against `high`, since only `high` showed a clear gain.